# `trajectory.py` and `render.py` in computer-use-best-practices

`computer_use/trajectory.py` handles the on-disk transcript, the images and a per-run scratch directory in the computer-use-best-practices project, the macOS computer-use reference implementation in anthropics/claude-quickstarts. `computer_use/render.py` covers terminal output, which consists of turn headers, deltas, usage and banners.

```
computer_use/
  render.py             terminal output (turn headers, deltas, usage, banners)
  trajectory.py         on-disk transcript + images + per-run scratch dir
```